"How Anthropic works with Claude Tag in Slack" is an on-demand webinar published by Anthropic. Claude Tag is the @Claude that Anthropic has in its own Slack channels. In the session, the people who built Claude Tag and who use it show exactly how they work with it, including the channels it lives in and the prompts they use. The featured speakers are Cat Wu, Head of Product for Claude Code at Anthropic, and Alexander Bricken, Member of Technical Staff at Anthropic.